**If we downgrade from Claude Opus to Haiku, do we lose our SDK spans?**

*Our service calls `claude-opus-5-6` through the Anthropic Python SDK and exports OpenTelemetry spans. We want to route cheap traffic to `claude-haiku-4-5-20251001`. I figured tracing was a perk of the newest models.*

Your spans will keep arriving. OpenTelemetry tracing in the Anthropic SDK, called SDK tracing, is available on every Claude model, so a change to the `model` value doesn't affect whether you can use it. The SDK creates the spans inside your application, one for each request that it sends, and your own OpenTelemetry exporter delivers them to your observability platform. If spans disappear after the change, look elsewhere: register the tracer provider before the first call, and confirm that `ANTHROPIC_OPEN_TELEMETRY` isn't `false`.